An agent for competitive analysis can draw on several building blocks at once. Background material (industry reports, competitor product documentation, CRM customer feedback, previous research summaries) and project instructions go in a Project called "Competitive Intelligence." Outside data arrives through MCP (Model Context Protocol) servers: Google Drive for shared research documents, GitHub for competitor open-source repositories, and web search for real-time market information. A "competitive-analysis" Skill is added as well. This is the example research agent that Anthropic builds in its guide "Skills explained."